**Q: Why does "leave-tracker" show up twice in Claude for Legal's employment plugin?**

The name belongs to both a command and a scheduled agent. `/employment-legal:leave-tracker` is the command you run to check open leaves for deadline alerts. The leave-tracker agent runs on a schedule, monitoring open leaves with hard deadlines every week. A third piece of the employment-legal plugin in Anthropic's Claude for Legal handles entry: `/employment-legal:log-leave` adds a new leave to the leave register. When an employee's leave begins, for example, log-leave is the command that records it, and the leave-tracker command is the on-demand check for deadlines.